**Q: I had it in my head that only the newest Fable release could run tools from code, and only on Anthropic's direct API. We're pinned to Claude Fable 5. Are we out of luck?**

You're fine. Claude Fable 5 (`claude-fable-5`), Claude Fable 5.1 (`claude-fable-5-1`), and Claude Fable 5.2 (`claude-fable-5-2`) all support programmatic tool calling, where Claude writes code that calls your tools in a code execution container. All three are listed for the Messages API on every supported platform: the Claude API, Claude Platform on AWS, Claude Models on Google Cloud (Anthropic managed), and Microsoft Foundry (hosted on Anthropic). Include the code execution tool at version `code_execution_20260120` or later.